"It says the key isn't restricted, but I never changed it," reports an engineer on a farm-equipment diagnostics assistant. Her Claude Console organization, linked under a Claude Enterprise parent organization, accepted the Enterprise Frontier Safeguards (EFS) and Enterprise Data Controls terms yesterday. Her script still sends last year's credential.

The key's age is the likely cause. A Console Admin API key made before the terms were accepted can fail against the Compliance API with "Insufficient scope: Activity Feed" or "Key not restricted to the organization". The remedy is a fresh one: an organization admin creates a new Console Admin API key on the Admin keys page of the Claude Console, after acceptance, and the script loads it:

```bash
export ANTHROPIC_ADMIN_KEY=sk-ant-admin01-...
```

That key reads her organization's events through `GET /v1/compliance/activities`. It is restricted to her organization, so other organizations under the same parent remain unreadable with it.